Anyone searching the Claude marketplace for a way to reach Dynatrace logs, metrics, problems and vulnerabilities will find a plugin built for that purpose, with DQL and Dynatrace Intelligence named as its means of access. That plugin is the Dynatrace MCP Server. It still has a listing, but the package is marked deprecated and nobody maintains it any longer, so the listing sends users to replacements.